Roof photos reach a drone-inspection company's Claude API requests through a vendor's connector that nobody in-house can change. Claude marks damaged shingles, but the boxes sit up and to the left of the damage when drawn on the full photo.

Claude returns pixel positions in the image it processed, after resizing it to fit the model's limits. The most reliable remedy is resizing before upload. When an upstream system rules that out, rescale afterwards: compute the size Claude resized the photo to, using the uploaded width and height and the called model's tier limits, then map each coordinate onto the original.

This fallback requires the uploaded image's pixel dimensions, so it does not apply to PDF uploads, whose pages are rasterized server-side at dimensions the developer doesn't control. For inspection reports arriving as PDFs, rasterize the pages yourself and pre-resize them.